**I'm new to this. My team has a particular way of doing things, with a set order and preferred defaults. How do I get Claude to follow it through a plugin?**

That is what skills are for. A skill in a Claude plugin teaches Claude one of your workflows: which steps come in which sequence, what the defaults are, and what good output looks like. You write skills as `SKILL.md` files placed inside the plugin, which is the package people add to Claude. A `SKILL.md` file has frontmatter and instructions, and a skill can also come with reference files and scripts. Writing the skills is the second step of building a plugin, right after laying out the folder and manifest.